`last_summarized_index` and `tokens_at_last_update` are two bookkeeping attributes of `InstantCompactingChatSession`, the Python class in the Claude Cookbook's "Session memory compaction" recipe. The first records the index of the last message included in the session memory, the background summary of the conversation. The second records the token count at the last memory update, so the class can check whether enough new tokens have been added to trigger another background update. Both start at 0.

```python
self.last_summarized_index = 0
self.tokens_at_last_update = 0
```